You started a self-hosted worker for Claude Managed Agents (beta), it authenticates with an environment key, and the polling count never rises above 0. This Python check, run from outside the worker host with your organization API key, reads that count:

```python
import os

import anthropic

client = anthropic.Anthropic()

stats = client.beta.environments.work.stats(os.environ["ANTHROPIC_ENVIRONMENT_ID"])
print(stats.workers_polling)
```

Java and PHP call the field `workersPolling`; C# and Go call it `WorkersPolling`. If it holds at 0, go to the worker host and make sure that `ANTHROPIC_ENVIRONMENT_ID` and `ANTHROPIC_ENVIRONMENT_KEY` are both defined there.